The classroom-ready rule of `k12-lesson-differentiation`, a skill in Anthropic's k12-teacher-skills repository, applies to every document and holds that the tiers run on what the teacher already has. Each resource named in a worksheet or the plan is one of three things: a printed block in the package, equipment the classroom has, or a sourced resource with its access path stated. An access path means exact title and source, plus a link when one could be confirmed. Anything harder to get stays out unless the teacher steered toward it. A visual that a task depends on prints on that task's worksheet, or the task is rewritten.